Tracing a bid back to its origin takes a location, a channel and two times in the claude-for-manufacturing plugin. The location is a file name and page, a sheet and row, or an email subject and date, held in `source_ref`. The channel, `received_via`, is one of `email`, `pdf`, `spreadsheet` or `pasted`. Arrival time is read from the email header or file into `received_at`, left null with a reason if nothing dates it, and `ingested_at` marks when the record was written. The supplier-bid contract makes all four required on the supplier bid record.